**Q: I asked for a specific idea to be tested in our Claude API latency search, and there's also a recently released feature that isn't on the usual list. Do those get in?**

Both do. A measured latency search includes every lever (candidate change) that fits the workload's shape, any lever you named, and any newer lever. Whatever is left out gets its own line in the plan with the reason beside it. One reason needs extra care: a lever is marked "not available" only after its documentation page has been fetched and confirms that. A cached availability table alone is never enough. The eval tests everything that runs, but a skipped lever never runs, so a wrong skip is the one decision the eval can't correct.